# Code review: a fallback configuration for Claude Sonnet 5.5

The change under review adds server-side fallback (Claude API beta, header `server-side-fallback-2026-07-01`), which retries on another model after a safety classifier refusal. The requested model is `claude-sonnet-5-5`, and `SONNET_5_ID` is a placeholder for Claude Sonnet 5's model ID.

```json
{
  "model": "claude-sonnet-5-5",
  "fallbacks": [
    {
      "model": "SONNET_5_ID",
      "tool_choice": "...",
      "thinking": { "type": "between_tools" }
    }
  ]
}
```

**Remove `tool_choice` from the entry.** Entries accept `model`, `max_tokens`, `thinking`, `output_config` and `speed`, and nothing else. This key will cause a 400 error.

**Remove the `between_tools` type.** An entry's `thinking` can't use it. If the top-level Claude Sonnet 5.5 request uses `between_tools` and falls back to Claude Sonnet 5, the attempt gets `thinking: {"type": "disabled"}`, so the interface should expect no thinking text.

**Check the conversation history.** Our app makes mid-conversation changes, which require every listed model to support `system` messages. Claude Sonnet 5 doesn't. Per-message effort is also a `system` message and falls under the same requirement. Note for other lists: Claude Opus 4.8 ignores per-message effort silently.

**Separate the shared request builder.** It also feeds batch processing and token counting, and neither accepts `fallbacks`. Count tokens using each model's ID.

**Use a different client.** The current one has client-side fallback middleware, and the SDK raises an error when that is combined with `fallbacks`. This path needs a client with no middleware.

**Keep the refusal handler.** When either the requested model or a fallback model refuses in an excluded category, the API returns the refusal and stops trying models.